**Q: I'm on a remote box. Ran the Sentry login for the autofix quickstart, approved it, and the browser landed on a localhost page that won't load. Broken?**

That's expected. On a remote machine the browser's redirect to `localhost:8976` fails to load, so copy that final URL and paste it back into the terminal. In the Sentry autofix quickstart (`anthropics/claude-quickstarts`), `npm run sentry-login` prints a URL where you approve the organization. On Sentry's screen, leave only **Inspect Issues & Events** and **Seer** checked. The script then stores an `mcp_oauth` credential in the Managed Agents vault, probes it, and prints a `credential: validation status` line. A status of `invalid` means the organization is rejecting the user-bound token, through SSO enforcement or a similar policy.